An organization on Claude Enterprise can collect the audit trail of the Claude add-ins for Excel, PowerPoint, Word, and Outlook at its own endpoint. So can a direct-provider deployment of those add-ins on Amazon Bedrock, Google Cloud Vertex AI, Microsoft Foundry, or an LLM gateway. The Claude for M365 feature that these organizations and deployments qualify for is the custom OpenTelemetry (OTEL) collector.